**Q: We just shipped a release candidate of our MCP SDK and people are using it happily. Does that count as a "stable release" for tiering?**

A release candidate doesn't fit the definition. For the Model Context Protocol (MCP) SDK tier requirements, a stable release is a published version explicitly marked as production-ready. The example given is version `1.0.0` or higher with no pre-release identifier such as `-alpha`, `-beta` or `-rc`. So `1.0.0` matches that example, while a version ending in `-rc` does not. Tier 2 needs at least one stable release, Tier 1 needs a stable release with clear versioning, and Tier 3 doesn't require one.